Late on a Friday, Owen's test for his Claude Code mod fails, and the assertion alone doesn't tell him why. He starts sprinkling print statements through his hooks.

The output of `claude plugin test` may already have the cause. A failed test's output includes a block headed `the engine reported:`, which lists errors about stubs, the hooks a test registers to answer in Claude Code's place. Two messages mean a stub is wrong or missing.

`returned neither { value } nor { deny }` means that a stub for a mods API call returned a bare value, which fails the test. Owen fixes it by wrapping the answer:

```typescript
on('store.get', () => ({ value: 7 }))
```

`no implementation for` followed by a name means that the mod made that call and no stub answers it. The fix is to register a stub under that name with `on`.